**Designing a support bot on the Claude Messages API that varies effort turn by turn. What are my options, and does it matter which I pick?**

There are two, and they treat the prompt cache differently. The first is changing the request's top-level effort between turns. Doing that mid-conversation can invalidate all or part of the cache. The second is the per-message form of effort, which keeps the cache, but only on the models and `thinking` settings that accept it.

For a bot that relies on a cached prefix, confirm that your model and `thinking` setting accept per-message effort before you build around it. Whichever form you use, check afterward that `cache_read_input_tokens` is still nonzero in the responses.